**Q: I've parsed plenty of JWTs. For a small MCP server, isn't it simpler to decode the token and verify it in a few lines of my own code than to add a dependency?**

Don't write your own token validation, even for a small server. A protected Model Context Protocol (MCP) server acts as an OAuth resource server: it validates access tokens that an authorization server issues. Hand-written validation is one of the common mistakes in that role.

Rely on well-tested libraries for all three parts of the job: signature checks, claims validation, and authorization decisions. You still supply the values those checks compare against, such as the issuer you accept and the audience you expect.